The `ip-clause-review` skill (Anthropic's claude-for-legal, `ip-legal` plugin) has Claude write one block per IP clause. The block gives what the clause says in plain English; what's market for that agreement type, side and jurisdiction; a risk level; why it matters; a proposed redline if needed; and a decision call. The risk line offers four levels:

```markdown
**Risk:** 🔴 Critical | 🟠 High | 🟡 Medium | 🟢 Low
```

When it is uncertain whether the clause achieves the intended IP allocation, Claude is to flag it for attorney review and state the factors cutting both ways.